**Should I report `streaming is required for operations that may take longer than 10 minutes` as a server problem?**

*It started right after I raised `MaxTokens` in my Go app. I figured Anthropic's servers were rejecting me.*

The servers never saw that request. The Anthropic Go SDK produces this error itself. Before sending a non-streaming Messages request, it estimates from your `MaxTokens` value how long the call could run. When that estimate exceeds 10 minutes, it returns this message and doesn't send anything, which explains why raising `MaxTokens` triggered it.

The recommended fix is to stream the response: call `client.Messages.NewStreaming()` in place of `client.Messages.New()`. If you have to stay non-streaming, a non-zero `option.WithRequestTimeout()` on the client or the request also prevents the error, although an idle connection can still drop.